**Looking up RBAC groups with the Anthropic Go SDK**

Seeing which role-based access control (RBAC) groups an organization has starts with GET /v1/organizations/rbac_groups. In Go the answer is a `*pagination.PageCursor[anthropic.BetaRBACGroup]`, obtained from the beta method `client.Beta.Organization.RBACGroups.List` with an `anthropic.BetaOrganizationRBACGroupListParams` query. Fetching just one group uses GET /v1/organizations/rbac_groups/{rbac_group_id}, which produces a `*anthropic.BetaRBACGroup`. No params struct is involved there, and the group's ID string goes to the beta method `client.Beta.Organization.RBACGroups.Get`.

```go
var query anthropic.BetaOrganizationRBACGroupListParams
groups, err := client.Beta.Organization.RBACGroups.List(ctx, query)

single, err := client.Beta.Organization.RBACGroups.Get(ctx, groupID)
```